A writer may want a language model to reach for unusual words or surprising sequences rather than always picking the most probable continuation. What needs to change in that case is the amount of randomness in the model's predictions during text generation. The parameter that governs this randomness is called temperature, a term used for language models generally and not specific to Claude.